The `evaluated_permission` field helps a client find pending calls when it reconnects to a Claude Managed Agents session with async tools (beta). From the threads' events, collect the custom tool calls and the calls whose `evaluated_permission` is `ask`. The field is `evaluatedPermission` in Java and PHP and `EvaluatedPermission` in C# and Go. Keep one entry for each call, because the primary thread also lists its subagents' calls.